The Writing Style rule of the earnings-analysis skill, in the earnings-reviewer agent plugin of Anthropic's financial-services repository, has four points for earnings update reports. Sentences lead with numbers, so the report says "Revenue grew 15% to $1.2B" and not "Strong revenue growth". The abbreviation "vs." replaces "versus". The prose is direct and concise, and it focuses on what is new.